`archived_at` is a read-only String attribute of the `anthropic_federation_issuer` data source in the Anthropic Terraform provider. That data source describes a registered external OIDC identity provider trusted for the jwt-bearer grant. When `archived_at` is set, all rules that reference the federation issuer reject token exchange.

```hcl
output "archived_at" {
  value = data.anthropic_federation_issuer.example.archived_at
}
```